**Pre-approving one workflow or all of them for runs without a prompt**

Suppose a saved Claude Code dynamic workflow called `triage-issues` has to start under `claude -p` or in an Agent SDK application. Those runs have no approval prompt, so the launch of this subagent-orchestrating script is decided by the session's permission evaluation. Permitting only that saved workflow takes an allow rule carrying its name:

```text
Workflow(triage-issues)
```

This follows the general pattern `Workflow(<name>)`. To permit any workflow rather than a single one, drop the parentheses and put plain `Workflow` in the allow rules.